Two topics are handled by one skill in the Chameleon Control plugin for Claude. One is connecting the Chameleon Control connector. The other is using that connector to answer questions on six subjects: Chameleon projects, buildings, apartments, controllers, heating zones and meters. The skill holding this guidance is named `control`.